Opposing counsel admitted the delivery date at a hearing, so a trial lawyer assumes that the date needs no citation in the factual part of his brief.

The brief-section-drafter skill, from the litigation-legal plugin in Anthropic's claude-for-legal repository, takes a stricter line. It requires every fact in a statement of facts to cite the record by a page and line reference, a docket entry or an exhibit. It adds that "or conceded" is not a substitute for a record cite. When a fact is established by a concession or stipulation, the skill tells Claude to cite the stipulation document or the hearing transcript where the concession was made.

For the delivery date, the cite is therefore the transcript of that hearing. This fits the skill's stated purpose of producing a draft that is cited to the record and checkable.